`subject` is an optional field of a `gcp_service_account_key` Bundle credential in the Claude Tag API (beta, Claude Enterprise organizations only). It holds the email address of a Google Workspace user to act as. When it's omitted, Claude acts as the service account. Using `subject` requires the service account to have domain-wide delegation, which a Google Workspace administrator grants.